Horizontal scaling, for a Model Context Protocol (MCP) server, means running multiple instances of the server behind a load balancer, which distributes incoming client requests among them. It is the typical answer to growth in traffic. One instance can serve the few clients that connect early on, but a single MCP server instance won't scale to handle thousands of clients. Spreading clients across instances does add a complication on the StreamableHTTP transport, because one client's requests might be routed to different instances.